**Q: `ChainedTokenCredential authentication failed` in Claude Code on Microsoft Foundry. Do I have to have an API key for this to work?**

No, an API key is one of two routes. This error on Microsoft Foundry most likely means you aren't authenticated in the current shell, and either of these addresses it:

- Confirm that the `ANTHROPIC_FOUNDRY_API_KEY` environment variable is set.
- Sign in with the Azure CLI so that the default credential chain can find your account:

```bash
az login
```

If you meant to use a key, check that the variable is really set in the shell that launches Claude Code. If you have no key, the Azure CLI sign-in is the route to take.